The Zoom plugin's /setup-zoom-mcp skill gives Claude two conditional instructions in steps 2 and 3 of its workflow. If MCP is appropriate, Claude is to identify the likely Zoom MCP surface and the transport assumptions. If MCP alone is not enough, Claude is to define the REST API responsibilities separately. Each step depends on its own condition, so the REST part is written only where MCP falls short.